**I've got unpushed commits on my feature branch, yet my worktree-isolated subagent in Claude Code doesn't see them. Don't subagent worktrees start from wherever I am?**

Not by default. Subagent worktrees use the same base branch as the `--worktree` flag, so they branch from your repository's default branch. To change that, set `worktree.baseRef` to `"head"` in your Claude Code settings. With `"head"`, new worktrees branch from your current local `HEAD` and carry your unpushed commits; inside a worktree, `"head"` resolves to that worktree's `HEAD`. The default value, `"fresh"`, branches from the default branch on the remote, usually `main`. Those are the only two accepted values, so you can't set `worktree.baseRef` to a branch name.